The desktop support manager at a university department finds that Claude has been saving interactive pages onto staff laptops, and the department has decided it doesn't want them there. These pages are live artifacts: interactive pages that Claude saves on people's computers. The department uses Claude Desktop on third-party (3P), the setup in which Claude runs through a provider the organization chooses, such as Amazon Bedrock. Since the week of December 7–11, 2026, admins of 3P organizations can turn off live artifacts, which stops Claude from making them. As the admin, she can switch the feature off. Anthropic listed this control in its December 12, 2026 changelog among the options for organizations on 3P.